**Q: Our team has direct Messages API calls, a Managed Agents setup, and a Microsoft Foundry deployment. Can one config switch enable Claude's fast mode everywhere?**

No single switch covers all three, because each product enables fast mode (higher output tokens per second at premium pricing) in its own place:

- **Messages API:** put `speed: "fast"` on the request itself.
- **Managed Agents:** put `speed: "fast"` on the agent's model object.
- **Microsoft Foundry:** omit `speed`. The deployment determines the speed, so send requests to a deployment of a fast mode model such as `claude-opus-5-5-fast`.

Shared code that adds `speed` to every call will therefore need a separate path for Foundry. Availability also varies by model and platform, and some models require the `fast-mode-2026-02-01` beta header in Messages API requests.